A Working Group (WG) Lead in the Model Context Protocol (MCP) project must meet one requirement beyond those shared with Interest Group Facilitators: a commitment of 2-3 hours per week to WG activities. The shared requirements, such as holding at least Member status on the MCP Contributor Ladder, still apply. SEP-2149, a Specification Enhancement Proposal created on 2025-01-15, sets this time commitment. As a Final proposal, it reflects the design when it was accepted and omits later changes.